**Q: I've used the Claude API for a long time, and as far as I know no Claude subscription includes anything toward it. Still right?**

Half right. Claude API usage is billed separately from paid Claude plans, as you expect. However, three plans do include something toward it: Claude Max, Ultra, and Team plans come with monthly credits for the Claude API. The products themselves remain distinct. A paid plan gives you Claude on the web, desktop, and mobile, while the Claude Console is the developer platform that provides API keys and access to Claude models for applications and integrations. So a Max, Ultra, or Team subscriber gets monthly API credits and still sets up Console access separately for API usage.